**startShareView and attachShareView (Zoom Video SDK for Web)**

`startShareView(canvas, userId)` views a user's screen share, and `stopShareView()` stops viewing; both return `ExecutedResult`. `attachShareView(userId, element?)` and `detachShareView(userId, element?)` attach and detach a share view, and each returns `Promise<VideoPlayer>`. The four methods are part of `Stream`, the media object in the Zoom Video SDK for Web. The argument order differs: the canvas comes first in `startShareView`, and the user ID comes first in the attach and detach calls.

```typescript
stream.startShareView(canvas, userId);
stream.stopShareView();
```